**Age limit and image output**

Elena runs an after-school club for fifteen-year-olds. Her plan is to have each student sign up for Claude directly and use it to make lifelike photos and short clips for a class magazine.

Neither part of the plan works. Anthropic's first-party consumer services, meaning the ones Anthropic offers directly to consumers, are restricted to users 18 years and older, so her students cannot use them. Separately, Claude does not produce photorealistic image or video output, so it would not supply the lifelike pictures or footage for an adult user either. Anthropic lists both points among its child safety protections.

Products built by other developers follow a different path. If such a product lets minors interact directly with Anthropic's models, Anthropic's Guidelines for Organizations Serving Minors set out the additional safeguards that Anthropic requires for that audience.